**Q: Where do I tell Claude that a score runs 0 to 100, or that a summary should stay short? In the prompt?**

The April 2024 Claude Cookbook recipe on JSON extraction with tool use puts that guidance in the tool definition. Each property in the tool's `input_schema` can carry a `description` string, and the recipe writes ranges, length limits and example values there as plain text. These entries come from its Python `print_summary` tool:

```python
"summary": {
    "type": "string",
    "description": "Summary of the article. One or two paragraphs max.",
},
"coherence": {
    "type": "integer",
    "description": "Coherence of the article's key points, 0-100 (inclusive)",
},
```

The `print_entities` tool gives example values the same way, describing its `type` field as "The entity type (e.g., PERSON, ORGANIZATION, LOCATION)." The user prompt then carries only the tagged input and the instruction to use the tool.